**Get Chat Project Usage and Get Project Usage (Claude API)**

Get Chat Project Usage and Get Project Usage are two organization analytics endpoints in the beta Claude API reference, and both carry the same description. Each returns activity broken down by project for a given day, with cursor-based pagination that splits the results into pages. The chat variant has `apps/chat` in its path, and the other does not.

```
GET /v1/organizations/analytics/apps/chat/projects
GET /v1/organizations/analytics/projects
```